**Reference: the Zoom Video SDK for Web `Stream` beyond camera and microphone**

The navigation guide in the Zoom plugin for Claude arranges the Zoom Video SDK for Web in 4 levels. The `ZoomVideo` module, the default export, is Level 0, the root singleton `VideoClient` is Level 1, and the `Participant` object is Level 3. Between them, Level 2 contains the feature clients and the media `Stream`, which the guide labels the main interface. Besides video and audio, the `Stream` holds five further groups of functions.

| Group | Functions |
|---|---|
| Screen share: sending | `startShareScreen(canvas, options?)`, `stopShareScreen()`, `pauseShareScreen()`, `resumeShareScreen()`, `isStartShareScreenWithVideoElement()` |
| Screen share: viewing | `startShareView(canvas, userId)`, `stopShareView()`, `attachShareView(userId, el?)`, `detachShareView(userId, el?)` |
| Screen share: status and rights | `getActiveShareUserId()`, `getShareStatus()`, `getShareUserList()`, `lockShare(isLocked)`, `setSharePrivilege(privilege)` |
| Annotation | `startAnnotation(...)`, `stopAnnotation()`, `getAnnotationController()`, `canDoAnnotation()` |
| Processors | `createProcessor(params)`, `addProcessor(processor)`, `removeProcessor(processor)`, `isSupportVideoProcessor()`, `isSupportAudioProcessor()`, `isSupportShareProcessor()` |
| Camera control | `controlCamera(option)`, `requestFarEndCameraControl(userId)`, `approveFarEndCameraControl(userId)`, `declineFarEndCameraControl(userId)` |
| Phone | `inviteByPhone(country, phone, name)`, `cancelInviteByPhone(...)`, `hangup()`, `isSupportPhoneFeature()` |

The first three rows together form the single screen share group. Both `attachShareView` and `detachShareView` return a `VideoPlayer`. Processors serve custom effects, and the camera control functions are for PTZ (pan-tilt-zoom) control. None of these groups has a getter of its own on the client; all are reached through `client.getMediaStream()`.